"What 1,000 small business owners taught us about AI" is an article by Lina Ochman, Head of U.S. SMB at Anthropic, dated September 10, 2026. SMB refers to small and medium-sized businesses. In it, Ochman shares what she learned during the Claude SMB Tour, Anthropic's series of free AI workshops for business owners, and describes what is next for the program.